Beatriz administers Claude for an architecture practice and wants an archive of the team's work in Claude, including what it has learned about each person. She considered asking everyone to copy that text out of their settings by hand. The practice is among the small number of Team and Enterprise organizations on Claude's legacy memory experience, where that workaround is unnecessary.

Standard conversation history exports already include the memory synthesis, which is Claude's digest of insights across chat history, and the chat summaries. Every exported chat summary stays tied to the conversation it came from. Incognito chats are part of organizational data exports as well.

All memory is retained and exportable by admins in accordance with the organization's data retention policies, so those policies govern what Beatriz's export can contain.